**Q: Rust, Go, PHP: how is the Claude Tag namespace spelled in each SDK? I keep getting the casing wrong.**

The path is the same idea everywhere (beta, then organization, then Claude Tag), with spelling that follows the language. The base form is `client.beta.organization.claude_tag`, and these SDKs differ from it:

| SDK | Namespace |
| --- | --- |
| Rust | `client.beta().organization().claude_tag()` |
| Go and C# | `client.Beta.Organization.ClaudeTag` |
| PHP | `$client->beta->organization->claudeTag` |
| Java | `client.beta().organization().claudeTag()` |
| TypeScript | `client.beta.organization.claudeTag` |

Rust and Java use method calls at each step, but Rust keeps snake case while Java uses camel case. The Claude Tag API is in beta and limited to Claude Enterprise organizations; the SDKs send its `anthropic-version` and `anthropic-beta` headers for you.